**What an app needs before it can receive Zoom screen share frames**

Receiving raw screen share data through the Zoom Meeting SDK on Windows depends on two conditions, as stated by the partner-built Zoom plugin in anthropics/knowledge-work-plugins. One concerns the app's standing in the meeting: it needs recording permission, either by being host or co-host or by having that permission granted. The other concerns order: raw recording has to be started first and the share subscription made afterward. The call that starts raw recording is `StartRawRecording()`.

```cpp
SDKError err = g_recordController->StartRawRecording();
// ...create the renderer and find the sharing user, then:
err = g_shareRenderer->subscribe(userId, RAW_DATA_TYPE_SHARE);
```